A dull accounts payable (AP) automation saving $400k at a $40m revenue company should outrank a flashy customer-facing chatbot, and it should do so "every time." That comparison illustrates how Claude is told to sort AI projects when it reviews the companies in a private equity portfolio: dollars decide the order, and excitement does not. The instruction comes from Portfolio AI Readiness, the ai-readiness skill that Anthropic publishes in the private-equity plugin of its anthropics/financial-services repository on GitHub.